An esports league streams and records matches every evening, and Diego, its systems administrator, has some cleanup planned for the recording storage. He had intended to do it during tonight's tournament, while he is at his desk anyway.

The league uses Zoom Video SDK BYOS (Bring Your Own Storage), in which Zoom writes cloud recordings directly to an Amazon S3 bucket during recording, not after a session ends. Among its security best practices, the BYOS guide in the Zoom plugin of Anthropic's knowledge-work-plugins repository advises: "**Delete during off-peak hours** to avoid incomplete uploads."

For Diego, tournament evenings are the peak, so the guide's advice points away from his original plan. He moves the deletions to an off-peak time, early the next morning when no matches are scheduled, to avoid leaving uploads incomplete.